# How to export a Team or Enterprise organization's data from Claude

An organization data export gathers the conversation data and the user data for a whole Claude organization. Only the Primary Owner of a Team or Enterprise plan can start one, so confirm that you hold that role before you begin. An Owner who is not the Primary Owner cannot run it.

**Start the export**

Use either the Claude web app or Claude Desktop.

1. Click your initials in the lower left corner.
2. Choose "Organization settings" from the menu.
3. Click "Data and privacy."
4. Click the "Export Data" button.

The same page is at `https://claude.ai/admin-settings/data-privacy-controls`.

**Wait for the email**

The data arrives by way of a download link. After the export has been processed, the link is emailed to the address associated with your account. Generating the export can involve a small delay, so the message may not be in your inbox the moment you click the button.

**Download the file promptly**

The link lasts 24 hours, counted from when it is created. It also may work only once. For both reasons, download the file as soon as you see the email.

**If you miss the window**

An expired link, or one that won't open, is replaced by requesting a new export. Go back through the four steps above, from your initials to "Export Data," and watch for a new email with a fresh link.